Back from two weeks of leave, product designer Lena needs to learn what her team settled on for the onboarding flow. She types "What did we decide about onboarding?" into her company search.

Anthropic's Enterprise Search plugin treats a question of the form "What did we decide..." as a decision query. Its source-management skill gives Claude this ranking, where names starting with `~~` are placeholders for connected tools:

```
1. ~~chat (conversations where decisions happen)
2. ~~email (decision confirmations, announcements)
3. ~~cloud storage (meeting notes, decision logs)
4. Wiki (if decisions are documented)
5. Task tracker (if decisions are captured in tasks)
```

Chat leads because decisions happen in conversation, and email follows because it carries confirmations and announcements. The order weights results and is not a reason to skip any source, so a decision log in Lena's shared files can still inform the answer.